**Q: My Python MCP client already lists the server's prompts. I assumed the next step is to download a template and fill in the blanks myself with string formatting. Is that right?**

You don't need to do the substitution in the client. In MCP (Model Context Protocol), you request a specific prompt by calling the session's `get_prompt` method with the prompt name and a dictionary of arguments, and the prompt comes back with those arguments already interpolated:

```python
async def get_prompt(self, prompt_name, args: dict[str, str]):
    result = await self.session().get_prompt(prompt_name, args)
    return result.messages
```

The `args` dictionary has string keys and string values, and the server passes its entries to the prompt function as keyword arguments. Your method returns `result.messages`, the messages that make up the filled-in prompt.